**`targets.delete` argument order in the Python SDK: Bundle ID first, like `targets.create`?**

No, the positional argument differs. In the Claude Tag API (beta, for Claude Enterprise organizations only), `targets.create` takes the Bundle's `capp_` ID first. The delete call instead takes the Bundle target's `btgt_` ID positionally and the Bundle's ID as the `bundle_id` keyword:

```python
import anthropic

client = anthropic.Anthropic()

deleted_target = client.beta.organization.claude_tag.bundles.targets.delete(
    "btgt_011CZkZpBv9yQd6wKhAr8MnU1CZkZwPd5fSj8tMxUr3ZcH",
    bundle_id="capp_011CZkZjLP1cWxj5EtMmdgbq",
)

print(deleted_target.bundle_target_id)
```

A Bundle target is one attachment of a Bundle (a named set of access for Claude) to a Slack channel or workspace. This call removes that attachment alone, so Claude keeps access through any others. The Enterprise Admin API key in `ANTHROPIC_API_KEY` needs `write:claude_tag`.